An operations lead at a warehouse wrote a morning script that fires four separate alerts, several of them reading "0", all marked as important. She now ignores them. The `daily_summary` example listener in the email-agent demo of Anthropic's claude-agent-sdk-demos repository shows a tidier shape in TypeScript. A listener is a script that runs on an event and acts through a `context` object. This one starts a single message with the total number of unread emails, adds a line only for each category that isn't empty, and sends everything in one `context.notify` call. The priority is `"high"` only when urgent mail exists and `"normal"` otherwise. Below, `urgent`, `hasAttachments` and `newsletters` are filtered arrays, and `other` is the count of regular emails.

```typescript
const parts = [`☀️ Good morning! You have ${unread.length} unread emails`];

if (urgent.length > 0) parts.push(`\n• ${urgent.length} urgent 🚨`);
if (other > 0) parts.push(`\n• ${other} regular 📬`);
if (hasAttachments.length > 0) parts.push(`\n• ${hasAttachments.length} with attachments 📎`);
if (newsletters.length > 0) parts.push(`\n• ${newsletters.length} newsletters 📰`);

await context.notify(parts.join(""), {
  priority: urgent.length > 0 ? "high" : "normal"
});
```